# How Claude is told to deliver a check for understanding

These steps follow the output instructions of `k12-check-for-understanding`, a skill in Anthropic's anthropics/k12-teacher-skills repository that builds short formative math checks. The example topic is equivalent fractions.

1. **Choose the slug and plan two files.** The slug is a few lowercase hyphenated words, here `equivalent-fractions`. The check becomes `cfu_equivalent-fractions_student.html` and `cfu_equivalent-fractions_teacher.html`, each a self-contained HTML document. Markdown and a single merged file are both ruled out.

2. **Write the item text once.** Prompts, choices, their order and any figures must match exactly across the two files. The skill has Claude reuse one version of the text, and gives the reason: this is what makes the student handout safe to hand over unredacted.

3. **Keep the conversation out of the files.** Both documents read as though the check simply exists. Phrases such as "Confirmed with teacher", "by teacher request" and "as you asked" are excluded, along with any badge that holds them.

4. **Create the output directory and write into it.**

```bash
mkdir -p "$OUTPUT_DIR"
```

The student file goes to `"$OUTPUT_DIR"/cfu_equivalent-fractions_student.html`, and the matching `_teacher.html` file goes beside it. The runtime delivers from `$OUTPUT_DIR`, so a file written only to `/tmp` never reaches the teacher.

5. **Verify.** Claude lists the directory and confirms that both files are present and non-trivial. No trace of the checks it ran before delivering may appear inside either document.

When no `$OUTPUT_DIR` exists, the skill has Claude present both documents inline in its reply, clearly separated from each other.